After reviewing the scored test set for a travel-booking assistant built on the Claude API, an engineer has six notes, listed in the order he found them. The product lead reads the first two, sees minor issues, and stops.

Findings from an eval audit are best ordered by severity. The first tier holds problems likely to make the numbers actively misleading, meaning the eval could point to the wrong model, prompt or configuration. Examples include infrastructure errors scored as failures and a non-deterministic judge. The second tier holds problems that add noise or limit generality without flipping conclusions.

The engineer asks of each note whether it could reverse the lead's choice between two prompts. His fifth note, about infrastructure errors counted as wrong answers, moves to the top. The notes that only narrow how far the results generalise follow it.